A dispatcher asks Ingrid's Rust chatbot about conditions in three towns, the reply from the Claude API contains several tool requests, and her code runs only the first one it finds.

The Rust client in the official Model Context Protocol (MCP) tutorial, version 2026-07-28, executes every tool call in a response and collects the results. A tool request arrives as a `tool_use` content block. With those blocks gathered in `tool_uses`, the client reads three fields from each:

```rust
let mut tool_results = Vec::new();
for tool_use in &tool_uses {
    let name = tool_use
        .get("name")
        .and_then(Value::as_str)
        .context("tool_use block has no name")?;
    let id = tool_use
        .get("id")
        .and_then(Value::as_str)
        .context("tool_use block has no id")?;
    let input = tool_use.get("input").cloned().unwrap_or(json!({}));
    // call the tool and push its result
}
```

A missing `name` or `id` is an error, while a missing `input` defaults to `{}`. The `id` becomes the `tool_use_id` of the matching `tool_result`.